Anthropic's October 7, 2026 changelog post about monthly API credits for the Max, Ultra, and Team plans included a note on timing. It stated, "The credits reach accounts over a few days." The credits in question are for the Claude Platform and are claimed by linking a Claude Console organization.